**Q: I keep mixing up token budgets and session budgets in the Anthropic Ruby SDK. Did token budgets arrive in August 2026 too?**

Token budgets came months earlier. Version 1.35.0 of the Anthropic Ruby SDK added them on 2026-04-16, together with `user_profiles` and the `claude-opus-4-7` model. The August addition you are thinking of was session budgets, a separate entry in version 1.61.0 (2026-08-07).

For token budgets or `user_profiles`, 1.35.0 is the first version with support. User profiles kept growing afterward: version 1.68.0 (2026-09-01) added `external_user_onboarded_at` and sorting the list by name with `order_by=name`, and version 1.71.0 (2026-09-15) added a `workspace_id` parameter to the user profiles methods.